At a building supply wholesaler, the purchasing coordinator has three loose ends. A credit memo is waiting to be applied, a supplier has issued a credit for damaged goods, and an order placed last week now needs to be recorded as money owed.

NumbersGame MCP, listed in the Claude marketplace as a way to query and update QuickBooks Online and Xero from Claude, names a tool for each. Two of its listed tools apply credits: `apply_credit_memo` for a credit memo and `apply_vendor_credit` for a vendor's credit. A third, `convert_purchase_order_to_bill`, turns a purchase order into a bill. These tools line up with the listing's description of the write-back features, which includes "apply credits, convert a purchase order to a bill." With the wholesaler's books connected, the coordinator can ask Claude for all three changes in one conversation.